To get a list of potential security concerns in a codebase, each with a detailed explanation, before making a commit, start by opening a Claude Code session in the project. Either entry point works: the "Code" tab of Claude Desktop, or the `claude` command run in the project directory in a terminal. With the session open, one command starts the analysis:

```
/security-review
```

The last step is reading through what Claude reports about each issue. The automated check complements manual code review and does not replace it.